The Anthropic SDK for Google Vertex, a TypeScript/JavaScript library for reaching the Claude API via Google Vertex AI, installs from npm with one command:

```sh
npm install @anthropic-ai/vertex-sdk
```

Its client class is called `AnthropicVertex` and is a named export of the package, so the import uses curly braces:

```js
import { AnthropicVertex } from '@anthropic-ai/vertex-sdk';
```